**Fiduciary-Grade AI at Thomson Reuters: why verification comes first**

Thomson Reuters is a global content and technology company with more than 175 years of history. It builds AI for legal, tax, accounting, compliance and other high-stakes professional workflows. Among its legal products are Westlaw and Practical Law, which serve legal research and practical guidance, and CoCounsel Legal, its professional-grade legal AI platform.

The company calls its approach to professional AI Fiduciary-Grade AI™. The term describes AI that is grounded in authoritative content, shaped by deep domain expertise and embedded directly into professional workflows. The aim is output that is transparent, verifiable and defensible when the stakes are high.

Westlaw illustrates the idea. In a July 8, 2026 Anthropic article, Thomson Reuters CTO Joel Hron said the model on its own is not the reason a lawyer can rely on a Westlaw answer. He credited three other things: decades of curated case law, the daily work of 2,700+ domain experts around the world who annotate and enhance that content, and the evaluations that Thomson Reuters builds on top of models like Claude. Responsibility stays with a person, since, in Hron's words, "That human professional is still the one who is accountable for the end work product."

Because of that accountability, Thomson Reuters rebuilt legal research around agents tuned for what Hron called "not just search and not just retrieval, but citation validation and verification." Professionals can then review the sources, verify them and apply their own judgment. Hron said research that "would take dozens of hours" now arrives "in a matter of minutes." What arrives is a starting point, which the professional evaluates and refines.